Engineers at Nuro disliked watching over approval prompts in Claude Code, while the company's security and legal concerns ruled out skipping permissions altogether. An in-house prototype tried to settle this: a hook passed every pending action to a small model, approved routine actions automatically 90 percent of the time, and sent sensitive ones to Slack so a person could review them. Its builder was staff software engineer Kai Zhou. Anthropic's August 7, 2026 article says he set it aside once auto mode, Claude Code's classifier-based permission setting, was released.